**The Claude for Government admin portal**

The admin portal is where administrators set up and manage Claude for Government for their agency. It opens in a browser, at the agency's Claude for Government address followed by `/gateway`. It isn't part of the Claude Desktop app, even though that app is where users work with Claude after moving from Claude for Government Web. Which view of the portal opens depends on the person's role.